A marketing technologist wants to give Claude one more add-on in her campaign channels without dropping the three it already has. She is unsure whether to send just the new one.

Sending only the new one would remove the others. In the beta Claude Tag API, Update Bundle Plugins treats `plugin_ids` as a replacement for the Bundle's entire list of Plugins. She first reads the current identifiers, then posts the full list with her addition:

```
GET  /v1/organizations/claude_tag/bundles/{bundle_id}/plugins
POST /v1/organizations/claude_tag/bundles/{bundle_id}/plugins
```

The `GET` is Get Bundle Plugins, which returns the identifiers of the Plugins the Bundle holds. On the `POST`, null or an empty list for `plugin_ids` clears every Plugin, and omitting the field changes nothing.

The Plugin she adds has to be available to her organization. The three existing ones can always be kept, since the Bundle already holds them.